**Briefing for engineering leads: Claude Opus 4.5 is deprecated**

**What happened.** On November 23, 2026, Anthropic announced the deprecation of Claude Opus 4.5. The announcement was aimed at API accounts, and its instruction was to move any app that calls the model to a newer one before Claude Opus 4.5 retires.

**Why it matters.** Retirement takes effect platform by platform. In Anthropic's words, "Once Opus 4.5 retires on a platform, requests to it there fail." An app that still calls Claude Opus 4.5 at that point stops getting responses from the model on that platform.

**Who has to act.** Two groups have work to do. People who chose Claude Opus 4.5 themselves should change it everywhere they set it. Where an administrator set the model, Anthropic's advice was to ask the administrator to make the change.

**What the work involves.** A new model ID, the string that selects a model in a request, is one part. Anthropic also pointed to the migration guide, which lists further changes that should be tested ahead of retirement. Plans should include time for that testing as well as for the ID change.

**Which deadline applies.** Confirm the platform first. Anthropic gave January 22, 2027 for several platforms, including the Claude API, but Amazon Bedrock and Claude Models on Google Cloud (Google managed) set their own schedules, and their dates can differ. Teams on either of those two platforms should not assume that the January date is theirs.